Dividing passes by the length of the whole list seemed reasonable to a recycling company's developer, until the resulting percentage did not line up with the Security posture page for their Claude Enterprise organization.

Two kinds of entries in the Compliance API's Security posture response belong in neither the passed number nor the total. The first is anything whose `rating` is `descriptive`. The second is anything whose `status` is `attestation_not_enabled`, a manual control that nobody can attest to. Such an entry is rated `not_attested`, but the page shows it as Descriptive and does not count it.

Excluded entries still deserve a look. The `descriptive` rating can hide a control that could not be read, marked by `status` `not_evaluated`. The developer removes both kinds from the denominator and lists any `not_evaluated` entries beside the percentage.